Session creation works fine for a hiking-guide generator until the developer adds a $12.00 ceiling. Then it returns a 400, although the amount `"1200"` (cents) and the currency `USD` are both valid.

One cause to check is the models involved. A Claude Managed Agents session budget is measured in list cost, which prices tokens at each model's public list price, so a model without a list price cannot be budgeted. A budgeted create is rejected with a 400 if an unpriced model is used by the session's agent, by any roster agent (an agent it may delegate to) or by the advisor.

The developer should go through the `model` of the main agent, of every roster agent and of the advisor. With list-priced models throughout, the budget can be set. Creating the session uncapped is the alternative, but a budget cannot be added to it afterwards.